One PHP script at a theatre's box office submits programme notes to Claude in the evening, and a separate scheduled script is supposed to pick them up later. The developer needs to know what to save between the two so that the second script can find the work.

The value to store is the batch ID from the Message Batches API. In the Claude PHP SDK, `$client->messages->batches->create(requests: [...])` returns a batch object, and its `$batch->id` is the argument for both `retrieve()` and `resultsStream()`.

```php
// submitting script
$batch = $client->messages->batches->create(requests: $requests);
file_put_contents('batch-id.txt', $batch->id);

// collecting script
$id = file_get_contents('batch-id.txt');
if ($client->messages->batches->retrieve($id)->processingStatus === 'ended') {
    foreach ($client->messages->batches->resultsStream($id) as $entry) {
        echo $entry->customID, "\n";
    }
}
```

`$batch->id` names the whole batch. It is different from `customID`, which the developer sets on each request to match results that arrive in any order.